**When a tunnel step doesn't match your name, tool or directory**

Three mismatches come up while following Claude Enterprise MCP tunnel steps. If the install was given a different name, write that name wherever `mcp-tunnel` appears, including in linked procedures. If the tool is Argo CD, `kubectl apply` or Kustomize and no instructions exist for it, follow those for Helm. If a Docker Compose command names no location, run it in the install's deployment directory. Behind these rules are the standing defaults, which apply unless a step overrides them: Helm commands use `values.yaml` and the name `mcp-tunnel`.